**When a hook sees only part of the body**

A large upload through Claude Code's self-hosted Agent Proxy can be forwarded in full while the request hook, the executable named `request`, inspected just part of it. A slow upload ends differently: the session gets a 503 and the hook never runs. In the hook's input, an empty line separates headers from body, and chunked content shows up as a single chunk. The size at which the hook's copy is cut short is the limit in `SELF_HOSTED_AGENT_PROXY_HOOK_MAX_BODY_BYTES`.